# Configuring and running an agent with the Claude Agent SDK for Python

Two classes from `claude_agent_sdk` carry an agent from definition to execution. `ClaudeAgentOptions` assembles the configuration, and `ClaudeSDKClient` runs the agent with it.

The options object has fields that include `model`, `system_prompt`, `mcp_servers`, `allowed_tools`, `agents`, `hooks` and `permission_mode`. Several of them take pieces built earlier. Custom tools do not go into the options one by one: `create_sdk_mcp_server` first bundles them into an MCP server, which is then passed in the `mcp_servers` dict. Sub-agents, the workers to which the main agent delegates, are registered by name in `agents`. They are spawned via the `Task` tool, and for that reason Anthropic's Agent SDK workshop example places `"Task"` in `allowed_tools` beside the custom tool names.

In the code below, `my_tool` and `another_tool` are functions decorated with `@tool`, and `researcher` is an `AgentDefinition`.

```python
from claude_agent_sdk import (
    ClaudeSDKClient, ClaudeAgentOptions, create_sdk_mcp_server,
)

my_server = create_sdk_mcp_server(
    name="myserver",
    version="1.0.0",
    tools=[my_tool, another_tool],
)

options = ClaudeAgentOptions(
    model="claude-sonnet-4-6",
    system_prompt="You are ...",
    mcp_servers={"myserver": my_server},
    allowed_tools=["mcp__myserver__tool_name", "Task"],
    agents={"researcher": researcher},
    permission_mode="bypassPermissions",
)

async with ClaudeSDKClient(options=options) as client:
    await client.query("Do the thing")
    async for message in client.receive_response():
        ...
```

Execution has three parts. The client opens as an async context manager and receives the configuration through its `options` argument. Awaiting `client.query()` delivers the prompt to the agent. An `async for` loop over `client.receive_response()` then yields the messages to process, and the loop body handles three kinds: `AssistantMessage`, `UserMessage` and `ResultMessage`. The values `"claude-sonnet-4-6"` and `"bypassPermissions"` are examples for `model` and `permission_mode`.